Sofia moved her meeting bot into a Docker container, and now it joins Zoom calls but gets no raw audio. She had skipped the sound setup because the server has no speakers or screen.

The meeting-sdk/linux skill in the partner-built Zoom plugin (anthropics/knowledge-work-plugins on GitHub) calls PulseAudio "The #1 issue for raw audio in Docker". With the Zoom Meeting SDK for Linux, raw audio requires PulseAudio and a config file even in headless environments. The skill's fix begins by installing two packages and creating `~/.config/zoomus.conf`:

```bash
apt-get install -y pulseaudio pulseaudio-utils

mkdir -p ~/.config
cat > ~/.config/zoomus.conf << EOF
[General]
system.audio.type=default
EOF
```

The file holds a `[General]` section with the single setting `system.audio.type=default`. Once `pulseaudio` and `pulseaudio-utils` are installed and the file exists, the skill's remaining step is to start PulseAudio with virtual devices.